**Why hooks and permission rules in managed settings give way after a Claude for Government sign-in**

An administrator who writes hooks or permission rules into a device's managed settings (for example, a system-level `managed-settings.json` file) will find them superseded after a user signs in to the Claude for Government gateway. At that point the Claude Code command-line tool, available there in early access, takes its policy from the organization's settings on the **Config** page. A few device values stay in effect: `forceLoginMethod`, `forceLoginGatewayUrl`, `env` variables that the organization has not set, and keys that Claude Code reads from every admin source.